After each demo for prospective customers, a sales engineer called Tomás removes the agent session he used on Amazon Bedrock. He has been writing "probably deleted" in his notes because he never looked at what came back from the call.

The answer is in the response. The beta Delete Session (Amazon Bedrock) endpoint of the Claude API, `DELETE /anthropic/v1/sessions/{session_id}`, returns a `BetaManagedAgentsDeletedSession` object. That object is the confirmation that the Managed Agents session has been permanently deleted. Tomás can print the response body and read it:

```json
{
  "id": "sesn_011CZkZAtmR3yMPDzynEDxu7",
  "session_id": "sesn_011CZkZAtmR3yMPDzynEDxu7",
  "type": "session_deleted"
}
```

He records the `session_id` value in his notes, since the `id` field is deprecated.